**Q: How do I speak a message to Claude instead of typing it? I use both a laptop and a phone.**

Use dictation, the feature that turns your speech into text in Claude's message box. The steps differ slightly by device. On your computer, press the mic, say what you want, and send the message when you're ready. On your phone, tap the mic, speak, and then tap the arrow to send. There is also a hold to talk option where the app offers it: keep the mic held down while you talk, and letting go sends the message. Whichever way you send it, Claude's reply to a dictated message comes back as text.